**For EFS through a vendor's product, who ends up holding the key, and who reads the Safety Cases?**

Your company does, on both counts. When Enterprise Frontier Safeguards (EFS, in beta) applies to the Claude requests you send through a software vendor's product, you hold your own bucket and your own key. The vendor's part is to help you set them up. Reviewing each Safety Case is a job for your team too, so decide who will handle that work. One coverage limit is worth noting while you plan: Enterprise Data Controls doesn't cover requests that go through a vendor.